**Can I tell who granted a service account its workspace membership? I figured only people would show up as the creator.**

Look at `created_by_actor_id` on the `BetaServiceAccountWorkspaceMember` object. This is the membership record returned by the Claude API's beta method Add Workspace To Service Account (`POST /v1/organizations/service_accounts/{service_account_id}/workspaces`). The field holds the tagged ID of the actor who created the membership.

The creator isn't always a person. The ID takes either the form `user_...` or the form `svac_...`, and `svac_` is the tag that service account IDs carry. The field's type is string or null, so your code should handle a membership where no creator ID is given.